An agency resells a market research assistant and passes lookup costs on to its clients. Its home-made meter counts every link that comes back and also counts attempts that failed. The totals never match what the agency pays for the Claude API.

The web search tool is billed per search. Each web search counts as one use, regardless of the number of results it returns, so a search with eight results and a search with two results cost the same search fee. A web search that fails with an error is not billed.

A failed search still arrives in a 200 response. Its `web_search_tool_result` block holds a single error object as `content`, with the type `web_search_tool_result_error` and an `error_code` such as `unavailable`. The agency's meter should stop counting links, leave those failed searches out, and apply the Claude API rate of $10 USD per 1,000 searches.